**The `inference_geo` parameter**

`inference_geo` is an optional body parameter of the beta Messages API (`POST /v1/messages`) on Claude Platform. It takes a string or `null` and specifies the geographic region in which inference processing for the request takes place. When a request does not specify it, the workspace's `default_inference_geo` is used.

```json
"inference_geo": "<region>"
```